Priya maintains a mod for Claude Code, an extension that registers hooks, and she uses it to build a timeline of each turn for her data team. She wants the timeline to include the tool calls that the API carried out on its own side, namely the advisor's.

Claude Code 2.1.290 gave her what she needs. That release added `serverToolUses` to the result of a mod's `turn.step` hook. The field lists the tool calls the API ran itself (the advisor), and each entry carries five things: its id, name, input, start and end. Priya's mod reads `serverToolUses` from the `turn.step` result, labels each advisor call by its name and id, and uses the start and end to place it on the timeline.